**Best way to read a Claude file's expiry from Java?**

*I'm adding an "expires on" column to an admin page. Part of our codebase still attaches `files-api-2025-04-14` to file requests. Does that matter for this?*

It does. `files-api-2025-04-14` is the old beta header of the Claude Files API, and requests that send it get the expiry value back only when an expiry is set on the file. For your column, use `client.files()` with no beta header and read `expiresAt()` on the `FileMetadata`:

```java
FileMetadata meta = client.files().upload(
    FileUploadParams.builder()
        .file(Paths.get("/path/to/doc.pdf"))
        .expiresInSeconds(86400L)
        .build());
System.out.println(meta.id() + " " + meta.expiresAt());
```

`expiresAt()` is an `Optional`, empty when the file has no expiry. The Files API is out of beta, and dropping the header requires Java SDK 2.56.0 or later.